**Glossary: Five Terms from Anthropic's 2026 Agentic Coding Trends Report**

**Multipliers.** The report names three factors that it predicts will drive acceleration in software development. They are agent capabilities, orchestration improvements, and better use of human experience.

**Step-function improvement.** This is the kind of gain Anthropic expects from the three multipliers, in contrast to linear gains. The multipliers are predicted to compound because each enables the others.

**Output volume.** The term covers how much work gets produced, such as features shipped, bugs fixed and experiments run. In Anthropic's internal research, engineers reported a net decrease in time spent per task category alongside a much larger net increase in output volume. The report takes this to suggest that AI increases productivity primarily through greater output rather than through simply completing the same work faster.

**Dual-use technology.** The report applies this label to agents because they benefit both defensive and offensive security uses. It predicts that threat actors will scale attacks, which makes it more important for engineers to build in security from the start. Anthropic's conclusion is that prepared organizations have the advantage: teams that bake security in from the start using agentic tools will be better positioned against adversaries equipped with the same technology.

**Agentic cyber defense systems.** These are automated agentic systems whose rise the report predicts. They enable security responses at machine speed by automating detection and response, keeping pace with autonomous threats.